**Background processes outlast calls, but not indefinitely**

A background process, one that a call starts and leaves behind, follows its own rules in a Claude Managed Agents cloud environment with async tools (beta). It doesn't keep the thread in the `running` status. It can survive the call's timeout, and it can survive an interrupt. Its life is tied to sandbox activity instead: when the sandbox gets no calls for a few minutes, the process can stop, and an open script doesn't prevent that.